Effort and prompt steering are two ways to tune how much Claude thinks on the Claude API, where thinking means reasoning through a problem before answering. Effort changes how readily Claude thinks and how deeply. Raise it if answers come out shallow. Lower it if routine requests cost too much or take too long. Steering from the prompt fits a narrower case, in which just one turn is unusually hard or unusually routine and needs a different amount of thinking.